**Method and URL for fetching a Workspace member in the Claude API?**

Use GET against `https://api.anthropic.com` with this path:

```
GET /v1/organizations/workspaces/{workspace_id}/members/{user_id}
```

That route is the Claude API's Get Workspace Member endpoint. Replace `{workspace_id}` with the ID of the Workspace and `{user_id}` with the ID of the User whose membership you want. The order of segments matters when you build the URL by hand: `organizations` comes first, then `workspaces` and the Workspace ID, then `members` and the User ID. A successful call returns status 200 with a `WorkspaceMember` object describing that user's membership.